**Q: Before I paste our webinar list in, I want to confirm that Claude won't load everything into Common Room. It saves only the rows I sign off on, correct?**

Correct. In the Common Room prospect skill's List Mode, which qualifies seller-supplied lists, Claude saves only the approved rows, and it does so through the skill's Step 5 save procedure, under which nothing is saved or segmented without the seller's approval. Each record is created from that row's own email, LinkedIn URL or domain. When the earlier lookup in Common Room's Prospector found a match, the record can be created from its Prospector ID.